The author of a connector checks which roles may call one of her tools and finds a shortened version of its name followed by a long run of hexadecimal characters. She was reading `connector_tool.tool_name` from the `anthropic_beta_rbac_role_permissions` data source in the Anthropic Terraform provider (public beta), which lists a role's permissions.

That field holds the published name of the connector tool, with an exception. When the published name contains characters outside `[a-zA-Z0-9_-]`, or collides with a reserved form, it is server-encoded into the form `{prefix}_{32-hex}`. The encoded value is a shortened readable prefix of the name plus a hash. It is stable, but the published name is not recoverable from it. A direct comparison between her tool's published name and `tool_name` will therefore not match when the name has been encoded.